**Self-check quiz: is your Messages API code ready for Claude Opus 5.6?**

*1. Your Claude Opus 4.5 request ends with an assistant turn that you started writing yourself. What happens on Claude Opus 5.6?*
This technique is called prefill, and it returns a 400 error. Code from Claude Opus 4.1 hits the same error. Replace prefill with system prompt instructions or with structured outputs, which make the response follow a JSON schema.

*2. The same code puts `output_format` in the request body. Does it work?*
It works only if the request adds the `structured-outputs-2025-11-13` beta header, and it returns a 400 error otherwise. The parameter is deprecated, so move its value to `output_config.format` (Ruby: `output_config.format_`; Java and PHP: `outputConfig.format`; C# and Go: `OutputConfig.Format`).

*3. A request marks 60 tools `strict: true`, which holds their inputs to each tool's schema. Is that too many?*
No. Claude Opus 5.6 accepts 256 strict tools per request, up from 20 on Claude 5.5 and earlier models. The limits on optional and union-type parameters don't apply to it, but the other JSON Schema limitations do.

*4. A response has the stop reason `schema_enforcement_failed`. Should you salvage it?*
No. In this rare case the structured output or strict tool call didn't match the schema. Throw the response away and retry a limited number of times. Amazon Bedrock reports the mismatch as an error and doesn't return the stop reason.

*5. A Claude API error opens with `'claude-opus-5-6' does not support tool types:`. What computer use mistake causes it?*
The request declared a computer use tool version older than `computer_toolset_20260801`, such as `computer_20251124` or `computer_20250124`. The 400 error message names the type it rejected.